# Briefing for accountants: the quarterly estimate from tax-season-organizer

**Subject.** The quarterly estimated tax document produced under `tax-season-organizer`, a skill in Anthropic's small-business plugin for Claude that prepares US federal tax material for a business owner's accountant.

**What the document must contain.** Two items are described as not negotiable. The header shows the tax year, and the Assumptions section lists every assumption: bracket rate, business structure, the exclusion of state taxes, the deductible half of self-employment tax, and the deductions that were not applied. The skill's reasoning is that an accountant adjusts the estimate from these levers, and a missing one forces a rebuild.

**Which year's figures are built in.** The brackets, wage base and due dates in `reference/calculation-assumptions.md` are 2025 figures. For any other year, Claude is told to say so loudly before any number appears, then cite current figures from IRS.gov or ask the owner. Inventing a bracket, wage base or due date is forbidden.

**Where the numbers may come from.**

- Xero supplies the profit and loss (P&L) report. For the skill's separate 1099 mode it also provides bills and payments by contact and, for US organisations, a 1099 report summary.
- MYOB supplies a P&L only. It is read-only, reaches back three financial years and has no contractor or vendor payee detail, so it helps the estimate but not 1099 prep.
- Gusto supplies payroll as actually run: wages, withholdings and contractor payments. With it, the estimate no longer guesses at payroll.
- Ramp and Expensify supply card spend and expense detail for the deduction side. Expensify's receipt filter surfaces expenses that will not survive substantiation, which the skill calls the flag an accountant most wants before filing.